**Q: My MCP App in Claude exports an image. I already have it as a `data:` URL string, so can I drop that straight into the download request?**

No, strip the prefix first. In the `contents` of an `app.downloadFile` request, each file's data goes in one of two fields: `text` for text, such as CSV, and `blob` for binary data, such as an image. The `blob` value must be standard base64 with no `data:` prefix, so pass only the encoded data. A `blob` that isn't standard base64 makes the request malformed, and the promise rejects with an error whose message includes `Invalid params for ui/download-file`. The method comes from `@modelcontextprotocol/ext-apps` 1.1.2 or later.